A human resources coordinator is preparing for a new hire's first day, a job that touches both HR and IT. He would like Claude's help with work that crosses those departments, but he does not want Claude to do anything in the company's workflow platform that his own account couldn't do.

The ServiceNow connector in the Claude marketplace addresses both points. Its listing says the connector runs governed cross-departmental workflows and actions across IT, HR, Customer Service, Security, Risk and more. The listing also states that it does this while respecting the user's existing ServiceNow permissions and security controls. For the coordinator, that claim means the access he already has in ServiceNow, and the controls already placed on it, continue to apply when he works through the connector in Claude.